**A working day with the Nakama, in order**

Shahboz Ibragimov, a business development representative on Anthropic's Japan team, described in October 2026 the schedule of his Claude Managed Agents fleet, which he calls the Nakama. These agents took over the preparation of work that had cost him a couple of hours each morning (routing leads, qualifying them, writing emails in Japanese or English) and had often left his CRM updates a day or more late. He reviews what they prepare.

**Before the team starts: Furiwake ("sorting").** This agent runs first. It reads the daily inbound queue and gives each lead to the right rep, balancing the number of leads and the priority of each and checking who is in that day. Every lead has an owner before anyone begins work. Each run ends with a report in a dedicated Slack channel that shows every lead in and every lead assigned.

**Once leads are assigned: Sabaki ("handling").** For the leads that went to Ibragimov, Sabaki qualifies each one, categorizes it against pre-set criteria and takes the next step defined for that category. It also updates the lead's Salesforce record and drafts the first-touch email.

**Every hour: Henji ("reply").** Henji scans his inbox for customer emails that need an answer and prepares a draft in Japanese or English, depending on the thread. Ibragimov can review, edit and send it.

**On its own schedule: Shoudan ("opportunity").** Shoudan reads recent customer interactions and pushes updates into Salesforce, so opportunity records stay current without manual data entry.

**End of day: Nokori ("what remains").** Nokori scans his calendar, reads the attached meeting transcripts, summarizes each meeting and drafts the follow-ups.

Sabaki, Henji and Nokori all draw their drafts from the fleet's shared knowledge base.